User profiles, managed at `/v1/user_profiles`, attribute Claude API requests to the end customers behind them. With attribution in place, a safety enforcement action can apply to one customer instead of the entire organization. The feature is meant for code that serves end customers: a platform, a gateway or resold API access. A request that carries no profile is not attributed to any customer.